**Q: Can I pull content out of a Managed Agents memory store, or fix a typo in it, without starting a session and asking the agent to do it?**

Yes. In Claude Managed Agents, a memory store (beta) is a workspace-scoped collection of text documents optimized for Claude. Each document is called a memory and is addressed by a path, for example `/formatting_standards.md`.

Memories are open to you as the developer. You can read and edit them directly, either through the API or in the Claude Console. That access is how you tune what the agent knows, import existing material into a store, or export what the agent has written. Your typo fix counts as a change to the memory, so it creates an immutable memory version like any other edit.